**Q: When the ai-governance-legal triage skill proposes a registry entry, it's just one table row that goes into the plugin's CLAUDE.md, right?**

That's right. The use-case-triage skill in Anthropic's claude-for-legal repository proposes a row with four columns: the use case description, the status (Approved, Conditional or Never), the conditions if there are any, and the reason if the status is Never. The template is:

```
| [Use case description] | [Approved/Conditional/Never] | [Conditions if any] | [Reason if Never] |
```

The row is to be added under "Use case registry" in this file:

```
~/.claude/plugins/config/claude-for-legal/ai-governance-legal/CLAUDE.md
```